New hires at a design firm get their equipment through an agent that looks up the role, then checks laptop stock, then files an order. The developer assumes that running three tools in a row requires some special reasoning mode and lists it as a blocker.

It isn't one. Claude can chain tool calls with or without interleaved thinking, the Claude Platform feature that places thinking between tool calls. What the feature changes is where in the turn the thinking appears. Without it, Claude thinks once at the start of the turn and then proceeds through the calls. With it, Claude can also think after the role lookup or the stock check.

On a model such as Claude Sonnet 5.5, interleaved thinking is part of adaptive thinking, on by default in the Messages API and always on in Managed Agents.